**bedrock-runtime user: do refusals reach me too?**

*Claude via Amazon Bedrock, some traffic on bedrock-runtime. Refused streams: supported, beta, which models?*

Supported, and not beta. Amazon Bedrock and Amazon Bedrock (bedrock-runtime) both list streaming refusals in the Messages API with status Available, for all models. A streaming refusal happens when a safety classifier stops a response partway. The stream ends with `stop_reason` `"refusal"`, and `stop_details` (`category` and `explanation`) arrives on the `message_delta` event. The behavior is always on.

Managed Agents isn't listed for either Bedrock option. The beta for Managed Agents refusals appears under the Claude API and Claude Platform on AWS, and Claude Platform on AWS is listed apart from Amazon Bedrock.